**Glovo in the Claude marketplace**

Glovo has a listing in the Claude marketplace on claude.com, where it appears under plugins at the address https://claude.com/marketplace/plugins/glovo. The entry carries the tagline "Anything delivered in minutes" and an "Add to Claude" button. The listing calls the combination "Glovo in Claude" and describes its purpose in two parts: helping users find anything they need in their city, and getting it delivered wherever they are in minutes. The breadth of the range and the speed of delivery are both claims that the listing makes.

Requests are made in ordinary language. The listing tells users to "ask in your own words for what you need," and it illustrates the range with seven example categories:

- skincare
- gifts
- clothes
- electronics
- pet supplies
- supermarkets
- flowers

These categories serve as examples of what a person might ask for, and they run from personal care to household shopping. Flowers come last in the series, introduced with the words "or even flowers."

Under the heading "Tools," the Glovo entry names the two tools that come with the plugin:

```
search_products
render_products_carousel
```

Both names are written in lowercase with underscores between the words, and both contain the word "products." The listing gives the two names without parameters or descriptions.